A merchant agent built on anthropics/commerce-agents handles inventory with four tools, `get_inventory_alerts`, `get_order_issues`, `get_pending_changes` and `stage_inventory_action`, and shows the outcome through `present_digest` and `present_change_preview`. That set belongs to the `inventory-operations` flow. Business performance is covered by `get_business_snapshot`, `query_metrics` and `get_campaign_performance`, displayed with `present_metrics`, and `run_analysis` is included on condition that `enable_analysis` is set. Those tools make up the `performance-insights` flow.